**How many exits does a refusal loop need?**

*Developer sketching pseudocode:* I'm falling back across several Claude models myself when one refuses. Do I vary the request per model, and when do I break out?

*Answer:* Put the models in the order you want them tried, and send each one the same request through the Claude API. Two conditions end the loop early. The first is success: a response whose `stop_reason` is anything other than `"refusal"`. The second is a refusal whose category is `reasoning_extraction`, which needs a different prompt. In Python, the checks after each `client.messages.create` call look like this:

```python
if response.stop_reason != "refusal":
    break
details = response.stop_details
if details and details.category == "reasoning_extraction":
    break
```

Any other refusal moves on to the next model. If the list runs out, the last refusal is the result.